Bashir installed a Claude Code mod that hooks tool calls so he can tally the commands run in his hobby robotics project. He follows the `stable` release channel. Now he wants Claude to batch tool calls into scripts, and his installed version is v2.1.324.

That version meets the general minimum of v2.1.323 for Code Mode, the experimental feature in which Claude writes JavaScript that makes the tool calls, but his mod raises the bar. Using Code Mode with a mod that hooks tool calls requires Claude Code v2.1.327 or later. Bashir updates and looks at the result:

```bash
claude update
claude --version
```

If the update on `stable` doesn't reach v2.1.327, he switches to the `latest` channel. Once the version is high enough, he starts a session with `CLAUDE_CODE_EXPERIMENTAL_CODE_MODE=1 claude`.